**Telling whether a tool answer arrived too late**

An answer to a workflow run's tool call can reach Claude Managed Agents (beta) too late to matter, and the symptom depends on the kind of answer. For a tool confirmation, the response is 200 even when it's late, so a success code is no proof of execution. For a tool result sent after the server archived the calling thread, nothing changes on the server, and the request can fail with 400; the Python SDK raises this as `anthropic.BadRequestError`. Find the thread in the session's thread list, and discard the result when the status shown is `terminated`.